`initialize()` on the session-list adapter is where a new chat begins in Anthropic's assistant-ui Managed Agents quickstart (claude-quickstarts). assistant-ui invokes it on the first message, and it calls `sessions.create()` to make the Claude Managed Agents session that backs the conversation. The first message then retitles that session server-side. As a result, the name in the app's sidebar matches the name shown in the Anthropic Console.